**Seeing teammates' changes without reloading**

*Question:* So four of us use a shared intake tracker that Claude built during our standup, and it's a bit clunky. Someone adds a row and the rest of us have to refresh to see it. I've hunted through the menus for a live-update switch and found nothing. What am I missing?

*Answer:* The way to get this is to ask Claude. Your tracker is a custom artifact, an interactive page that Claude built for your request, and you add features to it by describing them in the conversation. Write something like "Show everyone's changes as they happen, without reloading." That request is how a team sharing a custom artifact gets to see each other's changes as they're made.